**The first command says the thing already exists**

Halfway through connecting the company's Office assistant to AWS, a systems administrator at a publishing house hits an error on the first creation step. AWS reports that the item is already there, and she fears she must start over.

In the Bedrock setup for the Claude Office add-in, from Anthropic's claude-for-msft-365-install plugin, an `EntityAlreadyExists` error from `aws iam create-open-id-connect-provider` is fine. It means that an OIDC provider for that issuer already exists, and the `ClaudeBedrockAccess` role will trust it.

She doesn't have to look up its ARN, because the ARN is deterministic:

```
arn:aws:iam::<account>:oidc-provider/<issuer>
```

The issuer is `login.microsoftonline.com/<TENANT_ID>/v2.0`, built from her Azure tenant ID.

One check remains. The existing provider may lack the client ID of the app that the add-in signs in as. Any missing client ID is added with `aws iam add-client-id-to-open-id-connect-provider`.